**Q: A federation rule I'm reviewing has both `audience` and `subject_prefix` filled in. I read that as an AND rather than an OR. Correct?**

Correct. The `match` attribute in the Anthropic Terraform provider's `anthropic_federation_rules` data source holds the conditions that the verified JWT (JSON Web Token) must satisfy for the rule to apply, and all populated matcher fields must pass.

There are four matcher fields. `audience` checks the `aud` claim, `claims` is a map of exact-match pairs for top-level string-valued claims, `condition` is a CEL expression over the claims, and `subject_prefix` checks the `sub` claim. For the rule you describe, a JWT that passes `subject_prefix` but fails `audience` does not satisfy the rule.